**macOS broker redirect URI**

```
msauth.com.anthropic.claudefordesktop://auth
```

This string is the redirect URI for Claude Desktop on 3P when it signs in on macOS through the OS identity broker, the platform's Microsoft sign-in component. It is fixed, so it is entered exactly as written. Add it to the Microsoft Entra ID app registration that the feature signs in against, under **Authentication**, on the **Mobile and desktop applications** platform.